A Zoom Video SDK JWT payload, as the Zoom plugin's `ui-toolkit/web` skill in anthropics/knowledge-work-plugins describes it, has six required fields and one optional field. `app_key` holds your Video SDK Key. `role_type` is 0 for a participant and 1 for a host. `tpc` is the session or topic name, and `version` is always 1. `iat` (issued at) and `exp` (expiration) are both Unix timestamps. The optional field, `user_identity`, is a user identifier.

```typescript
const oPayload = {
  app_key: ZOOM_VIDEO_SDK_KEY,
  role_type: role, // 0 = participant, 1 = host
  tpc: sessionName,
  version: 1,
  iat,
  exp,
  user_identity: userName || 'User',
};
```